**Commands run for an audience that can't see them**

In a terminal agent that displays only a few lines per command, Claude Fable 5.1 might execute something purely to put its output in front of the user. The model needs to be told that the product collapses or hides tool results, and that anything the user should read belongs in the reply. Repeat that reminder after every hidden tool output. The Claude API mechanism for it is a beta feature, the turn-scoped system message, marked like this:

```text
role: "system"
clear_at: "next_user_message"
```